**I maintain a small logging shim for each Claude SDK we use (C#, Ruby, Rust). Can I paste the same property name for cache hits into all three?**

You can share it between two of them. The value you want is the number of prompt tokens the Claude API served from the prompt cache, and each SDK spells it in its own language's style. Ruby and Rust use the snake_case form, as Python and TypeScript do, while C# uses PascalCase like Go.

| SDK language | Cache read count |
|---|---|
| Python, TypeScript, Ruby, Rust | `response.usage.cache_read_input_tokens` |
| Go, C# | `resp.Usage.CacheReadInputTokens` |
| PHP | `$message->usage->cacheReadInputTokens` |
| Java | `.usage().cacheReadInputTokens()` |

Java exposes the count through method calls, and PHP uses a camelCase property reached with arrows.